**Where to track prompt cache tokens in the Claude Agent SDK**

A developer who wants to follow prompt cache usage in a Claude Agent SDK app looks at the result messages. Every result message carries two cache token fields, one named for cache creation and one named for cache reads. Such tracking helps after changing how a system prompt is structured for caching. The exact field names are `cache_creation_input_tokens` and `cache_read_input_tokens`.